# How to prepare an environment for v1 of the Anthropic Python SDK

These steps cover the interpreter and dependency changes for moving the `anthropic` package from a `0.x` release to v1. The upgrade to version 2 is a separate migration.

**1. Check the interpreter.** The lowest supported Python version rose from 3.9 to 3.10, so a project on 3.9 has to move to 3.10 or later. Pydantic needs no change, because Pydantic v1 and v2 both remain supported.

**2. Install the release.**

```sh
pip install --upgrade "anthropic>=1,<2"
```

**3. Clean up the requirements.** If `httpx_aiohttp` is listed, delete it. The `anthropic[aiohttp]` extra is sufficient in v1.

**4. Move HTTP objects to `httpx2`.** The SDK's HTTP layer is now `httpx2`, an API-compatible fork of `httpx` maintained by the Pydantic team. Any timeout, transport or client that you build and hand to the SDK must come from it, and annotations written as `httpx.X` become `httpx2.X`. Aliasing the import is the smallest edit, and renaming each reference also works:

```python
import httpx2 as httpx
from anthropic import Anthropic

client = Anthropic(timeout=httpx.Timeout(60.0, connect=5.0))
```

Code that passes only plain values such as `timeout=30.0` or `max_retries=3` likely needs no edit at this step.

**5. Redirect tools that hook `httpx`.** The mocking libraries `respx`, `pytest-httpx` and `vcrpy`, as well as OpenTelemetry or Sentry `httpx` instrumentation, keep running after the upgrade but silently stop seeing the SDK's requests. Make this call before anything imports `httpx`:

```python
import httpx2

httpx2.alias_httpx()
```

**6. Run a type checker.** `pyright` or `mypy` flags almost every v1 breaking change as an error, which gives you a checklist for the remaining edits.